**Replayed-thinking count (Claude API, preserved thinking)**

The replayed-thinking count is the number of earlier `thinking` blocks that a test run actually sent back to the Claude API. The preserved-thinking prefix check, which verifies that the conversation before a replayed block is unchanged, only has work to do when such blocks exist. Read this count before the drop count on every run. It can be empty for three reasons: a conversation's first request replays nothing, short turns may come back without a thinking block, and a harness that strips thinking sends none.